Nadia teaches a software testing course, and a student asks what should count as evidence when an AI agent says a pull request contains a bug. The agent's confident explanation is not enough for her, so she looks for a design with a stricter standard.

The `pr_review_crew` recipe in Claude Cookbooks, built on the Claude Agent SDK, has proof decided by code. The procedure has three parts. First, a fresh session writes the failing tests, separate from the agent that found the bugs. Second, the recipe's own code runs each test twice on both versions: the pull request's code and the code from before it. Third, a rule in code makes the call on whether the bug is proven.

Nadia can show her class that the agent supplies the test while code supplies the verdict. Bugs proven this way are the ones the patcher agent fixes.